The trial went well on a product manager's laptop, and now she asks the operations team to copy the same containers onto a shared server. An engineer wants to know whether the setup is locked down enough for that.

The Compose file from `/create-docker-mcp-tunnel`, the command in the mcp-tunnels plugin that stands up an Anthropic MCP tunnel with Docker Compose, is deliberately minimal. The quickstart keeps it that way for fast local testing.

For a hardened single-host deployment, the command points users to the "Deploy with Docker Compose" documentation. It names four measures as part of that hardened setup: a non-root user, a read-only rootfs (root filesystem), `cap_drop: ALL` and `no-new-privileges`. The engineer's next step is to follow that documentation for the shared server.